**Example of a monitor that starts with a skill?**

*I'm new to Claude Code plugins. I have a script that polls deployment status, and I'd like it running in the background only after my `deploy` skill is used. What do I write?*

Declare the script as an inline monitor in the plugin manifest, `.claude-plugin/plugin.json`:

```json
{
  "experimental": {
    "monitors": [
      {
        "name": "deploy-status",
        "command": "\"${CLAUDE_PLUGIN_ROOT}\"/scripts/poll-deploy.sh",
        "description": "Deployment status changes",
        "when": "on-skill-invoke:deploy"
      }
    ]
  }
}
```

The `when` value is what holds the monitor back: Claude Code launches `poll-deploy.sh` the first time `deploy` runs and keeps it going as a persistent background process. Without that line, the monitor would start at session start and on plugin reload. The `description` text shows up in the task panel and in notification summaries.